An agent in the SQL console and an AI SRE are among the AI agents that one database company built itself and placed in its product, where teams work with them directly. Claude Code is the tool used to create and iterate on them, so the tooling behind customers' AI experiences is partly AI-built. That description comes from Alexey Milovidov, co-founder and CTO of ClickHouse, in "The Claude Code guide for startups," dated August 20, 2026.